An engineer at a publishing house has a self-hosted Claude Managed Agents server up and running, and wants editors to hand manuscripts to an agent. She assumes uploading is ready as soon as the server starts, but she has never told the server where to keep anything.

That missing step is the obstacle. On a self-hosted server, the Files API, which lets clients upload a file once and refer to it by ID, is in preview and stays off until the operator provides a file store. The file store is the place that holds each file's contents.

It takes one of two forms. A bucket is the first. A directory is the second, and it is an option for servers on one host. If the publisher's servers all run on one machine, a directory will do; otherwise she supplies a bucket.